A payroll coordinator at a logistics firm spends most of her day working in Claude, yet every time a question touches the company's Workday system she has to switch windows and log in again. She wonders whether the two can be joined.

They can, through Sana from Workday, a plugin listed in the Claude marketplace at claude.com/marketplace/plugins/workday. The listing's own summary reads "Bring Workday agents, data, and actions into Claude." The plugin is a connector: it links Claude to Sana, so that Workday's agents, the data held in Workday and the actions Workday supports become reachable from inside Claude. To get it, she opens that marketplace page, where an "Add to Claude" link opens in a new tab.